**How detailed should a design request to Claude be?**

*Is there a model prompt I can copy the structure from?*

Claude Academy's "Create brand assets" use case has one, written for a coffee shop called Morning Ritual. It spells out concrete specifications for the assets:

- **Dimensions:** a 3.5" × 2" business card and an 18" × 24" flyer.
- **Contact details:** the street address and website for the card.
- **Print specs:** 32pt cardstock, soft-touch coating, bleeds and crop marks for the card.
- **Aesthetic:** dawn-inspired, with soft watercolor circles, paper grain and a premium, hand-crafted feel.

The prompt also asks Claude to follow the uploaded branding guidelines exactly. Swap in your own sizes, details and style to reuse the structure.